**My app streams a Managed Agents thread, but nothing shows until an event is finished. Is there a way to see output while it's still being generated?**

Yes. The beta Stream Session Thread Events endpoint in the Claude API (`GET /v1/sessions/{session_id}/threads/{thread_id}/stream`) has an optional query parameter named `event_deltas[]`, typed as an array of `BetaManagedAgentsDeltaType`. Setting it makes that connection also receive streaming deltas, `event_start` and `event_delta`, while an event is being produced and before the event itself arrives. These deltas act as a preview, and the regular events still come through.

Request `agent.message`, `agent.thinking` or both. Treat the deltas as best-effort: the final event, when it is produced, holds the complete content.